**Q: Modernization Brief approved in the code-modernization plugin. What runs next?**

Phase 1's command. The Modernization Brief is the phased plan that `/code-modernization:modernize-brief` writes to `analysis/$system/MODERNIZATION_BRIEF.md`, and once the user has explicitly approved it, the next step is to run the command listed for its first phase. Every phase in the brief names exactly one build command on a line of this shape:

```
Command: /code-modernization:modernize-transform | -uplift | -reimagine      (exactly one)
```

Look at the `Command:` line under Phase 1 to see which applies. `transform` is a cross-stack module rewrite, `uplift` is a same-stack version bump, and `reimagine` is a greenfield rebuild.